Claude Code's worktree check on resume runs before a session is returned to its worktree, the separate working directory it was using. The check verifies that the worktree is still a checkout separate from the main one, and Claude Code declines to re-enter a worktree that fails. For a git worktree, the check reads its git metadata. A worktree with no git metadata, such as one created by a `WorktreeCreate` hook, can pass, although Claude Code still refuses some cases.